The text_editor tool, introduced by Anthropic on March 13, 2025 alongside its token-saving API updates for Claude 3.7 Sonnet, is designed for applications in which users collaborate with Claude on documents. It allows Claude to make targeted edits to specific portions of text inside source code, documents or research reports. According to Anthropic, working this way reduces token consumption and latency while increasing accuracy.